**Case study: modernizing the prose of a 180,000-word novel in one response**

A publisher wants Claude Opus 4.6 to rewrite an old novel in modern English, at about the original length, as a single output.

*Token estimate.* Claude Opus 4.6 predates the tokenizer introduced with Claude Opus 4.7, so it fits about 750k words in 1M tokens. At that ratio, 180,000 words is roughly 240k tokens in and 240k tokens out.

*Choice of API.* The synchronous Messages API caps Claude Opus 4.6 at 128K output tokens, which is too few. The Message Batches API raises the ceiling to 300K when the request carries the beta header `output-300k-2026-03-24`, and 240k fits under it.

*Cost of the manuscript text.* Base prices per million tokens (MTok) are $5 for input and $25 for output, and the Batch API takes 50% off both.

| | Tokens | Base cost | Batch cost |
|---|---|---|---|
| Input | 240k | $1.20 | $0.60 |
| Output | 240k | $6.00 | $3.00 |
| Total | | $7.20 | $3.60 |

No prompt caching is used here. Its rates on this model are $6.25 per MTok for a 5-minute cache write, $10 for a 1-hour write, and $0.50 for a read.

*Alternatives.* Eight other models support the same 300k batch beta: Claude Opus 4.7, Opus 4.8, Opus 5, Opus 5.5, Sonnet 4.6, Sonnet 5, Sonnet 5.5, and Haiku 5.5. The estimate must be redone before switching. The current tokenizer fits roughly 555k words (2.5M Unicode characters) in 1M tokens, so on a model that uses it, the same 180,000 words come to around 324k tokens. That exceeds 300k, and the rewrite would need more than one response.